User Review is Step 4 of tres-rollup-rules, a skill in the TRES Finance plugin for Claude Code that proposes rollup rules (rules that merge repetitive sub-transactions into one entry per interval). At this step the skill directs Claude to offer four options: approve all proposed rules, approve specific rules by number, provide feedback so Claude can re-analyze, or cancel so that no rules are created. Claude is told to wait for the user's response before going on. The instruction is explicit: "Never create a rule without explicit confirmation."